When the CA certificate on your MCP tunnel approaches its expiry, you can replace it while traffic keeps moving. Claude Platform (MCP tunnels research preview) permits up to two active certificates per tunnel for this purpose. Add the replacement first, move the proxy to the new key pair with a redeploy, and verify that traffic still passes. The last step in the Claude Console is **Revoke** on the outgoing certificate's row, after which it remains visible, marked **Revoked**.